**Q: Our models run on Amazon Bedrock. I assumed the gateway we put in front of Claude Code still needs an Anthropic API key. Is that right?**

That depends on the upstream provider, and for Amazon Bedrock the answer is no. An LLM gateway for Claude Code forwards requests with a provider credential that matches the place it sends them. When the upstream is Amazon Bedrock, Google Cloud's Agent Platform, or Microsoft Foundry, the provider credential is a set of cloud credentials with model access. An API key from the Claude Console is the credential for the case where the upstream is the Anthropic API.

In both cases the provider credential is configured on the gateway and never appears in client commands.